**Model support for tool search in the Claude Agent SDK**

Tool search, which defers tool definitions and loads them on demand in the Claude Agent SDK, is supported on Claude Opus 4, Sonnet 4, Haiku 4.5, and later models. Google Cloud's Agent Platform has a higher bar: there it needs Opus 4.5, Sonnet 4.5, Haiku 4.5, or a later model. With earlier models the SDK loads tool definitions upfront, and the `ENABLE_TOOL_SEARCH` environment variable cannot override that. Microsoft Foundry deployments hosted on Azure reject tool search server-side, so the SDK loads definitions upfront for them too.